Tool calls are a Medium-concern indicator in the enterprise risk tier assessment for Agent Skills. The indicator covers instructions that direct Claude to use bash, file operations or other tools, and it calls for reviewing which operations are performed. The matching checklist step is to list all bash commands, file operations and tool references in the Skill. Reviewers should also weigh the combined risk when one Skill uses file-read tools and network tools together.